**The walkthrough I watched for the Small Business plugin was in Cowork, and I can't find Cowork anywhere. Does that mean I can't use it?**

No, Cowork isn't required. The workflows in the Claude for Small Business plugin can be run in Cowork, but if you don't see Cowork, start a new conversation in Claude and follow the same steps. You still need the plugin installed and set up first. After that, a short prompt such as a request to close out the month or get ready for payroll starts the matching skill, for example `/close-month` or `/plan-payroll`.